**How to feed Claude a team-edited file through its whole life cycle**

A file that other people can edit, and that your user would not expect Claude to trust, should reach the Claude API only inside a `tool_result` block. These steps apply to models with preserved thinking, where earlier content must stay unchanged for later thinking to remain valid.

**Set up.** Declare a file-reading tool on the first request, or add it later in a system message, and have your code answer whenever Claude calls it.

**First delivery.** Once the next user message is in place, append the call and, immediately behind it, the result. In Python:

```python
def deliver(messages, call_id, text):
    messages.append({"role": "assistant", "content": [
        {"type": "tool_use", "id": call_id, "name": "read_file",
         "input": {"path": "AGENTS.md"}}]})
    messages.append({"role": "user", "content": [
        {"type": "tool_result", "tool_use_id": call_id, "content": text}]})

deliver(messages, "toolu_app_agents_md_1", file_text)
```

Claude's answer comes after these two messages.

**A teammate updates the file.** Leave the earlier pair untouched. After the next user message, call `deliver` again with an `id` that has not been used, one pair per version.

**A version turns out to contain injected instructions.** Here you do edit history, because safety comes before valid thinking. Replace that result's `content` with a short note such as "Removed.", but retain the `tool_result` block, which its `tool_use` needs. Remove the text from any message or summary that repeats it, and delete the `thinking` and `redacted_thinking` blocks after the first place it appeared. Then go through the tool calls made since that point and undo what you need to, because later turns might already have followed the injected text.